**How can I tell whether Claude reasoned before a bad answer?**

*One of my prompts gets an off-target reply through the Claude API. I can't tell if Claude thought about it at all, or where it went wrong. How would you dig in?*

Start by confirming that thinking, Claude's reasoning ahead of the answer, took place. Scan the response's `content` for blocks of type `thinking`, and read `usage.output_tokens_details.thinking_tokens` for the number of output tokens spent on it.

Next, get the reasoning in readable form. Send the same request again with `display` set to `"summarized"` in the `thinking` field. Many models default to `"omitted"`, which returns blocks without text. Reading the summary helps you find the spot where Claude misread your prompt.